Should a ferry-schedule assistant have to choose between careful reasoning and live lookups? Its developer assumed so, and split each question into a planning request and a separate request that fetches tide and weather data.

Claude Platform doesn't force that split, because thinking can be used together with tool use. Thinking is Claude's reasoning before it answers. A tool loop is the cycle in which Claude asks for a lookup, the application runs it, and the result goes back.

In that loop the application has blocks to return to Claude. The safe practice is to send each assistant turn exactly as it came, including `thinking` and `redacted_thinking` blocks. If one is edited, reordered or dropped from a run of blocks, the Claude API answers with a 400 `invalid_request_error` saying the blocks "cannot be modified". A `thinking` block with a signature and no text is valid and goes back too.